# Design note: order and terminals in a Docker Compose restore

The last part of a database restore of self-hosted Claude Managed Agents on Docker Compose follows a fixed order: server first, then record corrections, then file copies, then the rest of the stack.

**The server starts alone.** Naming the service keeps the sandboxes off while restored records are corrected:

```bash
docker compose up --build -d cma-server
```

Appending `lb` also brings up the load balancer, which applies to stacks that use `docker-compose.scale.yml`. An old release earlier than 0.16.0 has its own earlier service and command names.

**The client gets its own terminal.** You point the client at the server in a second terminal. Running `docker compose` there would hand the client's variables to the server, so Compose commands belong in the first terminal.

**Files are copied before sandboxes start.** Starting the sandboxes permanently deletes the `/workspace` files of sessions created since the backup, even with idle cleanup off. Each workspace is a volume named `<project>-ws-<session-id>`, and a short-lived container archives it:

```bash
project=<project>
session=<session-id>
docker volume inspect "$project-ws-$session" >/dev/null &&
docker run --rm --pull never --user 0 --entrypoint tar \
  --mount "type=volume,source=$project-ws-$session,target=/workspace,readonly" \
  "$project-sandbox" -C /workspace -cf - . > "workspace-$session.tar"
```

The inspection must succeed before the copy runs. The container uses the `$project-sandbox` image with `tar` as its entry point, mounts the volume read-only at `/workspace`, and streams the archive into `workspace-$session.tar`.

With the archives saved, `docker compose up --build -d` in the first terminal starts the rest of the stack.